Exporting a large CAD assembly takes several minutes, and a .NET developer wants Claude to stay useful until the file is ready. He finds the docs tutorial "Build an async tool loop", which covers async tools on the Claude Messages API: a slow call gets a `"running"` result now and its real result later. He needs the program in C#, not Python.

He appends a query string to the tutorial's URL:

```
?sdk_languages=csharp
```

The general form is `?sdk_languages=<name>`, and the name is `typescript`, `csharp`, `go`, `java`, `php`, `ruby` or `rust`. That program is the place to start. If a fetch tool that summarizes pages retrieves it, the tool should be asked for the code word for word. If the fetch fails or returns no program in his language, he adapts Anthropic's sample Python async tool loop instead.